Each hiccup in a harbor-logistics tool makes a hand-written retry wrapper launch a second copy of the cargo-manifest job, so dispatchers end up with duplicates. The wrapper treats every error as fatal.

Claude Managed Agents separates two kinds of error in the lifecycle of a session, the stateful interaction with an agent. After a retryable error, the status becomes `rescheduling`: the session is ready to be picked up by Anthropic's orchestration system, and the lifecycle leads from there to `running`. An unrecoverable error ends the session as `terminated`, which is irreversible and unusable.

The wrapper should leave a `rescheduling` session alone and consider a replacement only after `terminated`. Because `terminated` also covers normal completion, it should fetch the session first to check which happened. The errors themselves appear as `session.error` events in the event stream, not as a status value.